**Installing a plugin on a Claude Desktop SSH remote machine**

Installing a plugin on the remote machine lets its hooks run in Claude Desktop SSH sessions. Open a terminal on the remote machine and install the plugin from the plugin marketplace that you used on your computer. If that terminal doesn't find `claude`, install Claude Code there first. Afterward, start a new session and check that the hook runs. This route isn't for organization plugins or for hooks that your organization relies on to block actions, and if your organization limits hooks, your administrator adds the hook to managed settings instead.